For tasks to start in Claude Enterprise after Claude Desktop leaves a cloud provider, Claude Code's managed settings can't shut out Anthropic as a provider. The same holds for Code sessions and terminal Claude Code that run without the Claude apps gateway. If a provider list is set, the value it needs is `"anthropic"`, and the list is `allowedProviders`. Adding the value has a side effect shared with removing `forceLoginMethod` and `forceLoginGatewayUrl`: Anthropic accounts from outside the organization can then sign in to Claude Code in a terminal until login is restricted to the organization.